At a newsletter company, an agent asks to send a campaign through the company's mailing code. An editor leaves the approval prompt open, the agent is interrupted in the meantime, and the editor later clicks yes. The campaign goes out although the request had already been closed.

This is a pitfall of the basic Claude Managed Agents (beta) streaming loop for custom tools, the tools a client executes itself. For an `agent.custom_tool_use` event with `evaluated_permission: "ask"`, that loop awaits the approval inline and then runs the tool. If an interrupt closes the call before the tool starts, the tool still runs.

The reference custom tool loop for TypeScript handles this case. It keeps each call's state from the session's own events and requires `@anthropic-ai/sdk` 1.19.0 or later. It is the starting point for a client that real users depend on when a call can need approval or take over 325 seconds.